**How to contact support from inside Claude on a paid plan**

These steps apply to Claude Pro, Max and Ultra subscribers and to owners of Team and Enterprise plans. Along with Console Admins, these users can use all help documentation, chat with Fin (Anthropic's AI support bot), and receive further help from the human Product Support team.

1. Log in to your Claude account.
2. Click your initials or name in the lower left corner, select "Help," and then select "Get help." The support messenger opens, where you can search help resources or chat with Fin.
3. Click "Send us a message" to begin the chat.
4. Click "Accept," then pick your issue from the options shown.
5. Add details if you are prompted; whether this happens depends on the issue you chose.

If the problem needs more investigation or input from Product Support, Fin hands it over to that team.

**After the handoff**

Support is asynchronous. A specialist looks into the request once it reaches the team and writes back in the conversation you already started. How long that takes varies with your plan and with the severity of the issue.

There is no need to watch the messenger while you wait. Each reply shows up there and is also sent by email to the address on the Claude account you were signed in with when you opened the conversation. You can close the chat window at any point and answer from your inbox, because replying to the email continues the same conversation. If you have more than one Claude account, check the inbox belonging to the account you used to start the chat.